Picture a Skill script that installs a charting library and then requests data from an outside web service. On one product surface both steps are ruled out. Packages cannot be added during execution, dependencies are limited to the pre-configured set, and neither the internet nor external APIs can be reached. Agent Skills, the packaged instructions and code that extend Claude, face these three limits when they run on the Claude API.